`sandbox.excludedCommands` names commands that Claude Code runs outside its Bash sandbox, yet the way a command is invoked can keep it inside. Under a `docker *` entry, a full path or a `make` target can stay sandboxed:

```bash
/usr/local/bin/docker ps
make up
```

Claude Code can also keep a call sandboxed when a command starts with `sudo`, `eval`, `xargs`, or `unshare`, or when the command name comes from a variable. These shapes are among several others with the same effect.